**Outcomes of the `ui/open-link` confirmation modal**

A `ui/open-link` request from an MCP App, an app embedded in Claude by a connector, normally raises the **Open external link** modal for a web URL, and the user then makes one of two choices. Confirming opens the link in a new tab. Dismissing the modal, on the web and in Claude Desktop, returns a result to the app that has `isError: true`.